The grow-pipeline skill in Anthropic's small-business plugin runs four steps: a market read from web research, a prospect list, outreach copy and a CRM log. One of its approval gates covers invented data across all of them. In the skill's words, "No fabricated email address, phone number, or competitor fact enters the chain at any step." The rule applies as much to the competitor research at the start as to the contact details on the list.